Notes that an agent saves under a memory store mount during a Claude Managed Agents session go back to the store. Memory stores (public beta) hold text documents across sessions, and a change made with the agent's file tools leaves the same kind of record as one made from the host with `memories.update`. On self-hosted sandboxes, other sessions see the change only after the worker syncs. The record of each such write is an immutable snapshot called a memory version (`memver_...`), which supports an audit trail.